People without an extensive finance background can easily interpret the report, according to Sabra Williams of the United Way of Greater Philadelphia and Southern New Jersey. In her description, a user uploads a nonprofit's financial documents and the financial report is then generated automatically. The tool she was describing is Grant Guardian, which the Patrick J. McGovern Foundation built using Claude.